A table of five competitors is useful for reference, but it doesn't show relative positioning at a glance. A two-by-two matrix does: with revenue scale on the x-axis and growth rate on the y-axis, each company is plotted from the table's data. Because the quadrant chart is made of native PowerPoint shapes and positioned labels, moving a label, adjusting an axis, or adding another company requires no rebuild. A user gets this matrix by naming the two axes in a request to Claude for PowerPoint.